Running the `ant` Claude Platform CLI by hand against a mock server is one reason to start that server directly. In anthropics/anthropic-cli the test script manages the mock server, which is set up from the OpenAPI spec, most of the time. A contributor who wants to run it personally uses `./scripts/mock`:

```sh
$ ./scripts/mock
```